**Identical timestamps on every page**

Paging through a Usage and Cost Analytics API report by project or project tag (beta, header `analytics-usage-cost-2026-08-24`), you will see the first page's timestamp repeated on all following pages. Results can still change between pages, so matching timestamps there don't prove that the data held still. The timestamp sits next to `data` (`Data` in C# and Go) and is named `data_refreshed_at`, or `dataRefreshedAt` in Java and PHP and `DataRefreshedAt` in C# and Go.